Custom tools, which your own application executes, are the fallback in Claude Managed Agents (beta) when vault credentials don't fit. Self-hosted sandboxes are one such case, since `environment_variable` credentials are not yet supported there. After you register the tool, the agent emits an `agent.custom_tool_use` event. If the call is allowed, your orchestrator, which already holds the credential, executes it and returns `user.custom_tool_result` over the same authenticated event stream. You expose no public endpoint, and the secret stays unseen by the sandbox.